The TLS key exchange of Claude Code's self-hosted Agent Proxy is one cause of failed requests after the proxy is newly set up or updated. A program in a session, a server, a firewall, or a TLS-inspecting device can refuse it. The refusal can appear in three ways, each with something to check first:

- A 502 with `target TLS handshake failed`: rule out the certificates the proxy trusts.
- A 403 from a host, possibly from a firewall in front of it: check the request's credentials.
- An `agent_proxy_mitm_handshake_failed` log line: check that the program trusts the interception certificate authority (CA).